**Q: Is it enough to write "AI was used" on my MCP pull request?**

No. Under the Model Context Protocol (MCP) AI Contribution Policy, a disclosure has to cover the extent of the AI assistance as well as the fact that it happened. A reviewer should be able to tell, for instance, whether the tool only wrote documentation comments or whether it generated the code itself. A bare "AI was used" leaves that question open. Describe which parts of the work the AI handled and to what degree, so that a reviewer of your Model Context Protocol contribution can judge how much scrutiny to apply.